Step 2 (Extract) of the clinical-note-extract skill in Anthropic's anthropics/healthcare repository ends with two instructions. First, the record extracted from the clinical note is returned in the output shape that rules.md defines. Second, work moves on to Step 3, which is code validation, for every field whose schema entry has `type: code`.